Customers, invoices, payments, products, accounts and ledger entry lines are the subjects named by eight "list" tools available to Claude. Three carry customer names: `list_customers`, `list_customer_invoices` and `list_customer_payments`. Two carry supplier names: `list_supplier_invoices` and `list_supplier_payments`. The last three are `list_accounts`, `list_ledger_entry_lines` and `list_products`. All eight are part of the Pennylane connector, which gives Claude read-only access to the Pennylane accounting and financial management platform.